`ant auth login` with `--scope "org:admin"` and no other scope, run under a new `ant` CLI profile together with `--base-url https://api.anthropic.com`, yields an OAuth token bound to no workspace. That token can use the organization webhooks endpoints (`/v1/organizations/webhooks`) of Anthropic's Admin API. Here `admin` must be a profile name not yet in use:

```bash
ant auth login --profile admin --scope "org:admin" --base-url https://api.anthropic.com
```